The `CLAUDE.md` files in the `claude-code/claude-md/` directory of anthropics/claude-code-playground are real files that people on the team use, but they are not always exact copies. Before a file is added to this directory of the GitHub repository, it is scrubbed of anything project-internal. As a result, some of the published files may be lightly edited from the original.